Explore, the Claude page for finding artifacts that coworkers share, is in beta for eligible Team and Enterprise plans, according to Anthropic's changelog entry of December 9, 2026. The default differs between the two plan types. Team plans have Explore on by default. On Enterprise plans it is off, and it remains off until an owner turns Explore on in Organization settings.